**Marking who an MCP resource is meant for**

Some data on a Model Context Protocol (MCP) server is intended for the user, some for the assistant, and some for both. A server expresses this with an array drawn from two valid strings, `"user"` and `"assistant"`, where `["user", "assistant"]` signals content that serves both. A README aimed at the user could be described like this:

```json
{
  "uri": "file:///project/README.md",
  "name": "README.md",
  "annotations": { "audience": ["user"] }
}
```

In specification version 2026-07-28, that array is the optional `audience` annotation.